Working with Zoom Phone alert settings over the API calls for a different OAuth scope per operation. For adding, reading, listing with paging and deleting, the Zoom plugin's granular-scopes reference in Anthropic's knowledge-work-plugins repository lists the scopes below, each also available with `:master` in place of `:admin`:

```
Add an alert setting                    phone:write:alert_setting:admin
Get alert setting details               phone:read:alert_setting:admin
List alert settings with paging query   phone:read:list_alert_settings:admin
Delete an alert setting                 phone:delete:alert_setting:admin
```